A developer maintains a library's catalog search, where a filter can appear twice in one address and the order matters. He wants to know whether a proxy in front of it will merge or reorder those filters, and whether it screens them for bad input.

With the Claude Tag Custom Gateway sample (anthropics/claude-tag-wif-gateway-sample on GitHub), which proxies agent requests through `/services/{name}/...`, the query string is forwarded as received. Repeated names, their order and their encoding all reach the service unchanged. The gateway percent-encodes only those characters that a URL cannot carry.

It does no screening, though. The gateway neither reads nor checks the query, so validation is the downstream service's job. His catalog search has to check every filter value itself.